**More data is always better, right? I assembled 600 inputs for our Claude app's eval and sent them to the product owner for approval.**

At that size the approval probably won't mean much. Once an eval's input set runs well past a hundred cases, the owner tends not to review them all, and the sign-off exists so that someone who knows the app has actually read the inputs. You can keep a large set if you split the review. Have the owner read a stratified sample, meaning cases drawn from each kind of input in the set, and rely on programmatic checks for the rest. For a first eval, fifteen to a hundred inputs is the range to aim for.